Claude Tag can post the on-call handoff as a scheduled routine, for example every Monday. A routine is a job Claude runs on a schedule in a channel. Claude builds the handoff from the week's alert threads in the on-call channel, so the incoming engineer starts with what happened and what is still open. The message that sets up the routine should include a time zone.